**Pro gift for a Claude Pro subscriber**

A Pro gift, meaning a Claude gift subscription for the Pro plan, extends an existing Pro subscription when the recipient subscribes on the web. The extension equals the gift duration. This applies to web subscribers only: a person with an active subscription through the iOS App Store or Google Play Store has to wait until that subscription ends before redeeming the gift.